Design and Slides in Claude Desktop for Claude for Government (beta, version 6.6395.0 or later, turned on by administrators) let both you and Claude edit a design or slide deck. Your own hands-on work has an input requirement: to edit or export a design or deck yourself, you need a mouse or another pointing device. With the keyboard alone, you can still ask Claude to create one and to change it.